A school district's IT staff use a planning assistant on Claude Sonnet 5.6. Asked how long it would take to rewrite the device setup guides and introduce them across all campuses, it gave a very short estimate and no schedule.

The Claude API adds a note to the system prompt telling Claude Sonnet 5.6 roughly how fast it writes. For a task given to it, the model's estimate usually assumes that it does the work itself, and its plans might leave out timelines and waiting periods, such as for a rollout. It might also mention its speed or repeat the note.

The remedy is to ask for a timeline and name who does the work:

```text
Give a week-by-week timeline. Two technicians will do the work, and each campus needs a trial week first.
```